**"Your practice profile learns"**

The regulatory-legal cold-start-interview skill in Anthropic's claude-for-legal repository ends with a note titled "Your practice profile learns." The practice profile is the configuration written during setup, and the note says it improves with use. Output that feels off usually signals a position to tune. Users can say "update my playbook to prefer X" or "change my escalation threshold to Y", and the relevant skill writes the change. The skill claims: "Ten minutes of setup gets you a working profile. A month of use gets you one that reads like you wrote it yourself."